**Is the `user_id` inside a Claude Academy enrollment some Academy-only identifier? I was about to build a translation table.**

No table is needed. `actor.user_id` on an enrollment from the Admin API is the member's user ID, the same one that List members returns, so the two sets of records match directly.

Check the actor's type first. `user_actor` is the type for a member, and both `actor.user_id` and `actor.email_address` are present only for that type. Anthropic can add other actor types, so guard the read:

```python
actor = enrollment["actor"]
if actor["type"] == "user_actor":
    member_id = actor["user_id"]
```

The user ID is also the better join key than the email address, which is `null` when the member has no verified one.